The `packages` field of a Claude Managed Agents (beta) cloud environment supports six package managers for installing software into the sandbox. Specific versions can be pinned, and the examples show each manager's syntax.

| Field | Package manager | Example |
| --- | --- | --- |
| `apt` | System packages (apt-get) | `"graphviz"` |
| `cargo` | Rust (cargo) | `"hyperfine@1.18.0"` |
| `gem` | Ruby (gem) | `"rails:7.1.0"` |
| `go` | Go modules | `"golang.org/x/tools/cmd/goimports@latest"` |
| `npm` | Node.js (npm) | `"express@4.18.0"` |
| `pip` | Python (pip) | `"sqlalchemy==2.0.30"` |